A Model Context Protocol (MCP) client that sends many requests to one server does not have to rediscover that server each time. What it learned about the server's capabilities, identity and accepted versions can usually be kept and used again for later requests. In protocol version `2026-07-28`, this reuse is possible because the response to `server/discover`, the discovery method that all servers must implement, is typically cacheable.